**Q: I assume the Parallel API skill in the Claude plugin covers both Python and TypeScript, and plain REST too. Can you confirm?**

That's correct. The `parallel-api` skill, part of the Parallel plugin in the Claude marketplace, is for building apps and agents on the Parallel API through the `parallel-web` Python and TypeScript SDKs or through REST. An SDK is a software development kit, a library for calling the API from a given language.

The skill's description names six parts of the Parallel API that it covers: Search, Extract, Responses, Task, Decisions and Monitor. A developer can therefore use it with either language's `parallel-web` SDK or skip the SDKs and work with REST.